Something in a sports-statistics service fired bursts of Claude requests over the weekend, and the on-call developer wants a minute-by-minute trace of Saturday and Sunday to match against scheduled jobs.

In the Usage and Cost Analytics API (beta), `time_bucket_width` splits results into UTC buckets of `1m`, `1h`, or `1d`. Two rules apply here. Setting `time_bucket_width` makes `ending_at` required, and with `1m` a request can span at most 24 hours. The weekend therefore takes two requests. Saturday's, in the Python SDK:

```python
client = anthropic.Anthropic()

rows = client.beta.organization.analytics.usage.list(
    starting_at="2026-09-05T00:00:00Z",
    ending_at="2026-09-06T00:00:00Z",
    time_bucket_width="1m",
    order_by="time",
    order="asc",
)

for row in rows:
    print(row.starting_at, row.usage.requests)
```

Repeat with both dates moved forward one day for Sunday. Minutes with no usage produce no rows.